**Parent settings in Claude Code**

Parent settings is Claude Code's term for managed settings supplied by the application that launches it. Such an embedding host can be Claude Desktop, an IDE extension, or an app built on the Agent SDK, and it passes the settings through the SDK `managedSettings` option. Parent settings aren't guaranteed to take effect: by default, Claude Code can ignore them when an admin source, such as an MDM policy or a managed settings file deployed by the organization, supplies the policy.